**Worked example: one claim under the Acme Insurance manual**

This example applies rules from `cost_optimization/assets/policy_manual.md`, a sample-data file in Anthropic's claude-cookbooks GitHub repository. The file is an internal "Auto Claims Adjudication Manual" for the fictional insurer Acme Insurance. Its role limits are invented, and the claim below is hypothetical.

**Setting the reserve.** Suppose an Adjuster II judges that a claim will probably cost $45,000 in the end, although it could close at $20,000 if everything goes well. Section 6.3 says reserves must reflect probable ultimate exposure and not the best case, so the figure to reserve is $45,000. In the Section 6 authority matrix, an Adjuster II has reserve authority of $30,000, while a Senior Adjuster has $100,000, so the figure is above the handler's own limit.

**The move the manual forbids.** The adjuster might instead start at $20,000 and add a few thousand dollars at a time in order to keep clear of the limit. The manual calls this stair-stepping, meaning repeated small reserve increases made to avoid authority triggers. It is prohibited and audited monthly.

**Dealing with the customer.** Section 8.1 summarizes the core obligations of the NAIC Unfair Claims Settlement Practices Model Act, as each state has adopted it. Acme is to acknowledge the claim promptly, investigate it promptly and fairly, and affirm or deny coverage within a reasonable time. Should liability become reasonably clear, a fair settlement offer is owed. Should the outcome be a denial, the explanation has to be in writing and cite specific policy language. The full denial template in Section 7, DEN-FULL-01, has a [QUOTE POLICY LANGUAGE] placeholder where that wording goes, and Section 6.2 requires a Senior Adjuster or above for a coverage denial.